**Timeline: How Steno Arrived at Transcript Genius**

Steno is a legal support services company, and Transcript Genius is its AI-powered platform for analyzing legal transcripts. Anthropic's case study of the company describes these stages of the product's development.

**The starting problem.** Law firms that don't use Steno often keep transcripts on individual attorneys' desktops or Google Drives. An attorney who needs one has to email colleagues, and someone then combs through several transcripts that may each run to hundreds of pages.

**Centralized storage.** Steno responded by giving firms one central place to store all of their Steno transcripts.

**A larger ambition.** The three founders saw a chance to go much further with generative AI. They are Dan Anderson, Co-Founder and Chief Technology Officer; Greg Hong, Co-Founder; and Dylan Ruga, President and Chief Legal Officer.

**A technical obstacle.** Steno had explored AI solutions in the past. At first, legal transcripts were too long for the large language models (LLMs) then available to handle.

**The obstacle removed.** Claude's 200K context window reached the market. At that point, the case study says, the Steno team knew it had the tools needed to realize its product vision. Steno chose Claude 3 Opus to drive Transcript Genius.

**The first build.** "We had a proof of concept up within a week," Anderson said. He noted that one and a half engineers on the project were enough to build everything needed.